To see partial updates to a message while it streams, rather than only complete messages, a Python Agent SDK application sets `include_partial_messages=True` on its `ClaudeAgentOptions`. The partial updates then arrive as `StreamEvent` objects. Without that option, the application never receives one. Code that needs to recognize these objects imports the class from the types module of the `claude-agent-sdk` package:

```python
from claude_agent_sdk import ClaudeAgentOptions
from claude_agent_sdk.types import StreamEvent

options = ClaudeAgentOptions(include_partial_messages=True)
```